Michele Catasta, Replit's President and Head of AI, explained in Anthropic's Replit case study what the company needs from the model behind its agent: "We need a high IQ level in our agent." He compared models to a car engine and said Replit is building the entire car around it itself. For removing the barrier of entry to coding, he said, "the power of the model is what makes the difference." Replit's agent uses Claude.